**Raw video capture compared with cloud recording (Zoom Video SDK for Linux)**

Two of the common patterns in the partner-built Zoom plugin's Video SDK for Linux architecture guide deal with capturing a session. They start from different objects and report back through different callbacks.

| | Raw video capture | Cloud recording |
|---|---|---|
| Starting object | `IZoomVideoSDKRawDataPipe*` from `user->GetVideoPipe()` | `IZoomVideoSDKRecordingHelper` from `sdk->getRecordingHelper()` |
| Before starting | Have an `IZoomVideoSDKUser*` from a callback | `canStartRecording()` returns `ZoomVideoSDKErrors_Success` |
| Starting call | `subscribe(...)` | `startCloudRecording()` |
| Callback | `onRawDataFrameReceived` | `onCloudRecordingStatus` |

With raw capture, the frames come to your code. You implement `IZoomVideoSDKRawDataPipeDelegate`, override the frame callback to save or process each frame, and subscribe from inside `onUserJoin` or `onUserVideoStatusChanged`:

```cpp
class VideoCapture : public IZoomVideoSDKRawDataPipeDelegate {
    void onRawDataFrameReceived(YUVRawDataI420* data) override {
        // Save to file or process
    }
};

IZoomVideoSDKRawDataPipe* pipe = user->GetVideoPipe();
pipe->subscribe(ZoomVideoSDKResolution_720P, new VideoCapture());
```

A pipe is the object that carries another user's stream. The same subscription works for that user's screen share when the pipe comes from `user->GetSharePipe()`.

Cloud recording begins with a permission check, and the start call is made only if the check passes:

```cpp
IZoomVideoSDKRecordingHelper* rec = sdk->getRecordingHelper();
if (rec->canStartRecording() == ZoomVideoSDKErrors_Success) {
    rec->startCloudRecording();
}
```

What the delegate then receives is a status. The callback is `onCloudRecordingStatus(RecordingStatus status, IZoomVideoSDKRecordingConsentHandler* handler)`, and a status of `Recording_Start` means that recording has started.